**Copying a long document into the terminal just to send it to the Claude API feels clumsy, and I keep mangling it. Any better approach with the `ant` CLI?**

Leave the text in its file and refer to it. The `ant` CLI, which is the Claude API's command-line tool, understands an `@path` reference: an `@` sign followed by the file's path. When it builds the request, it reads that file and inlines the contents into the string field where the reference is used. A file called `report.txt` would be written as `@report.txt`. This inlining is one of the advantages that `ant` has over `curl` with hand-written JSON bodies.